Tomás maintains a Python server for his university library's catalog, built on the Model Context Protocol (MCP). He enjoys trying software before it ships, and he wonders whether that habit could be useful to the people who build the SDK he depends on.

It can: testing SDK release candidates against the draft specification is a listed way to help the MCP project. A release candidate is a version put forward ahead of a final release. The text to compare it with is the draft, kept in `docs/specification/draft/` in the `modelcontextprotocol/modelcontextprotocol` repository. The dated folders hold released versions, so they are not the target of this testing.

If Tomás finds a bug in the Python SDK, he opens an issue in that SDK's own repository. For a bug or unclear text in the specification, the issue goes in the specification repository.